**Records of auto-reload and manual credit purchases on the Claude API**

Someone reconciling Claude API spending on a prepaid account may wonder whether credits bought automatically leave a paper trail. They do: when auto-reload buys usage credits, the organization gets a record of that transaction, just as it does for any other usage credit purchase. The record is called a credit purchase receipt, and organizations on prepaid billing receive one per purchase.